**Why a plugin's manifest can hold values missing from `plugin.json`**

After an upload to the Plugins API (Claude Enterprise organizations only), a plugin's manifest may contain `commands`, `mcpServers`, `description`, `version`, or `license` values that `plugin.json` never set. The server merged them in from another file's frontmatter. The merge never overrides a value that `plugin.json` sets, and it leaves `hooks` out, because those remain with the skill. The other file is a top-level `SKILL.md`, and it contributes only if its frontmatter declares plugin components under a manifest key.